**Pairing conversation: why the session link needs a config value**

Two developers were looking at a TypeScript script that starts Claude Managed Agents sessions.

```ts
const session = await client.beta.sessions.create({
  agent: agent.id,
  environment_id: environmentId,
  title: "Nightly refactor",
});
console.log(
  `https://platform.claude.com/workspaces/${workspaceId}/agents/sessions/${session.id}`,
);
```

**Newcomer:** What does that URL open?

**Maintainer:** The session's live trace view in the Anthropic Console. Every session has one, and it shows tool calls and messages streaming in real time. We print it right after creation so nobody misses the start.

**Newcomer:** Why is `workspaceId` loaded from our config? I expected to read it off `session`.

**Maintainer:** The session response has no workspace field. The Console has no route that finds a session without a workspace in the path, either. The path needs the workspace that the API key belongs to, so we copied its ID from the Console URL bar and stored it next to the key.

**Newcomer:** Couldn't we hard-code `default`?

**Maintainer:** Only if our key belonged to the organization's Default workspace, and it doesn't. A `default` link to a session in another workspace opens a "Session not found" page.

**Newcomer:** Doesn't the Console forward you to the right place?

**Maintainer:** There is no automatic redirect. That page has a "Search workspaces" button that locates the session, but someone has to click it.

**Newcomer:** And if I'm on a remote shell with no browser?

**Maintainer:** Watch the events there with the `ant` CLI:

```sh
ant beta:sessions:events stream --session-id "$SID" --format yaml
```